**What browser permissions does the Zoom Cobrowse agent iframe need?**

Five of them, granted through the iframe's `allow` attribute. The Cobrowse get-started guide in the Zoom plugin for Claude uses this exact value on the frame that loads the Zoom-hosted agent portal:

```html
allow="autoplay *; camera *; microphone *; display-capture *; geolocation *;"
```

According to the guide, the attribute must include all of these. `autoplay *` covers auto-playing media, `camera *` and `microphone *` cover camera and microphone access, `display-capture *` is for screen capture, and `geolocation *` is for location services. Each entry is followed by a space and an asterisk, and entries are separated by semicolons.